**Q: I'm planning to have several agents classify inventory at once and append their results to one file. Did Anthropic's migration kit hit any trouble doing that?**

It did. In Run 2 of the Claude Code Migration Kit, the C → Rust port of tinyexpr on 2026-06-11, five parallel inventory classifiers contended on one shared TSV file. One of them stalled in the middle of an append, and the user had to be the one to notice. According to the kit's RUN-NOTES.md, the fix was shard-then-merge, so output goes into separate shards that are merged afterward instead of into one contended file. The fix also added mechanical `wc -l` receipts, meaning line counts as evidence of what was written, and a self-healing progress invariant.